Whether a piece of persistent UI state is scoped globally or to a session is decided at runtime in the design of the email-agent demo from anthropics/claude-agent-sdk-demos. Actions and listeners make that choice, and the template that defines the state type leaves it unset. The UI State and Components Specification expresses the choice as an optional scope suffix on the state ID, for example `:global` or `:session:{id}`.